An aquarium's exhibit-caption generator already calls the first-party Claude API, and the institution has decided to buy its AI usage through its AWS account. The lone developer has blocked out a month, assuming every route and request will need rewriting.

Claude Platform on AWS, the Anthropic-operated offering with AWS authentication and AWS Marketplace billing, uses the same API endpoints as the first-party Claude API. Three things differ:

1. **Base URL.** Its hostname is `aws-external-anthropic.{region}.api.aws`.
2. **Authentication.** AWS provides it, through SigV4 request signing or an API key.
3. **The `anthropic-workspace-id` header.** It identifies the workspace that the request targets.

The caption code keeps its endpoints as they are. If it's written in Python, the `AnthropicAWS` client (in beta, installed with `pip install -U "anthropic[aws]"`) handles SigV4 signing, builds the base URL from the region and sends the workspace header.